**Archived** is one of two list filters on the Claude Console's MCP tunnels page that show archived tunnels; **All** is the other. An MCP tunnel, available in research preview on Claude Platform, routes traffic to MCP servers in your private network. Archiving one permanently stops it from accepting connections, yet its entry stays viewable under either filter. Appearing in the filtered list does not mean that the tunnel can be used again.